`anthropic.Anthropic()` followed by `.messages.create(...)` is all the Python SDK needs for the simplest Claude Messages API call:

```python
message = anthropic.Anthropic().messages.create(
    model="claude-opus-5-6",
    max_tokens=1024,
    messages=[{"role": "user", "content": "Hello, Claude"}],
)
print(message)
```

The request names the model, sets `max_tokens` to 1024 and supplies a single `user` message. What comes back is a message with the role `assistant`. Its `content` is an array of blocks, for example `[{"type": "text", "text": "Hello!"}]`.